**I'm new to writing follow-ups. Is "just following up" fine under the outreach-composer skill, and what about polite phrases like "at your earliest convenience"?**

Both are on the banned filler list in the Slop Test, the draft-screening file of the outreach-composer skill in Anthropic's small-business plugin. "Just following up" and "just bumping this" are cut because they tell the reader that the follow-up has no content. For "at your earliest convenience," the file offers the plainer "when you get a chance." It notes that "I'd love to" usually means "I want to" and says to write that instead. "Let me know if you have any questions" is labeled a filler closer, to be replaced with a real ask.